Priya, a DevOps contractor for an insurance broker, is building a pipeline job that pushes Claude Code rules to one team. Before she asks the client for a credential, she needs to know which kind to request.

Writing an RBAC Group's Claude Code managed settings through `POST /v1/organizations/claude_code/managed_settings/rbac_groups/{rbac_group_id}` accepts an organization-level Admin API key that holds the `write:claude_code_managed_settings` scope. Both parts matter: the key has to be an Admin API key at organization level, and it has to include that scope. Her job sends it in the `Authorization: Bearer` header.

The key alone is not enough. The Claude Code Managed Settings API is in beta for Claude Enterprise organizations only, and each request also needs `anthropic-beta: ce-claude-code-managed-settings-2026-10-06`. Without that header, the call returns `404`.